The reach of fallback credit (Claude Messages API, beta `fallback-credit-2026-07-01`) is narrow. When a refused request is retried on another model with the token from the refusal, the discount touches only the prompt tokens that the first model read from its prompt cache. Those tokens are billed at the cache read price on the retry. Two things keep their usual price: the refused request, and every other token that the retry consumes.